A developer at a wedding venue has a Ruby app that reads inquiry emails. She asks Claude for JSON, calls `JSON.parse`, and copies each key into an object by hand. A missing key breaks the booking screen.

JSON outputs, one of the two structured outputs features of the Claude API, make Claude's response follow a schema. In the Ruby SDK, the schema can be a class. She extends `Anthropic::BaseModel`, declares each field, and passes the class to `client.messages.create` as `output_config: { format: ... }`:

```ruby
client = Anthropic::Client.new

class Inquiry < Anthropic::BaseModel
  required :name, String
  required :email, String
  required :tour_requested, Anthropic::Boolean
end

message = client.messages.create(
  model: Anthropic::Model::CLAUDE_OPUS_5_6,
  max_tokens: 1024,
  messages: [{
    role: "user",
    content: "Extract the key information: Ana Ruiz (ana@example.com) wants a tour."
  }],
  output_config: { format: Inquiry }
)

inquiry = message.parsed_output
```

The SDK derives a JSON schema from `Inquiry` and transforms it. The parsed result arrives in `message.parsed_output` as a typed Ruby object, so the hand-copying code can go.